**Q: We tested on one model and one surface without ever touching the mismatch setting. I assume the behavior carries over everywhere else we deploy?**

That assumption doesn't hold. With preserved thinking on the Claude API, the default for `prefix_mismatch_behavior` differs by model and by surface. The prefix check compares the `system` prompt, `tools` and earlier messages you send with what each `thinking` block's `signature` recorded. When the field has no value, the API may only record that check without applying it, so results from one deployment say little about another. A harness that moves between, say, Claude Sonnet 5.5 and Claude Haiku 5.5 should send `"error"` or `"drop_block"` explicitly, under the header that enables the field.